To place a person within an agency's Claude for Government setup, work upward through three levels. The individual is a user. That user sits in an organization, which is a group with a shared seat pool and shared policies. The organization in turn sits under the tenant, the top level that represents everything the agency has deployed. This arrangement of users, organizations, and tenant is the three-level hierarchy of a Claude for Government deployment.